A developer maintaining an internal admin dashboard for a publishing house has the ID of one integration saved in his records. He wants to look up only that item when someone opens its detail screen, without pulling everything the organization has.

In the beta Organization API on the Claude Platform, the Get Connector endpoint does this. It retrieves one of the organization's Connectors by ID:

```
GET /v1/organizations/connectors/{connector_id}
```

He replaces `{connector_id}` in the path with the ID he holds and sends a GET request. The endpoint differs from List Connectors, `GET /v1/organizations/connectors`, which returns the organization's Connectors with the most recently added first. Get Connector is the one that fits a lookup of a single Connector whose ID is already known.